`cacheScope: "private"` on the result of an MCP `resources/list` request limits caching to a single authorization context. In the Model Context Protocol 2026-07-28 schema it parallels HTTP `Cache-Control: private`: the response MAY be cached and reused, but only within the same authorization context. Caches MUST NOT be shared across authorization contexts, so a different access token, for example, requires a different cache.

```json
"cacheScope": "private"
```